An operator at a brewery-inventory software company added Git to the agent's container, pushed that single image to the company registry under a name of his own choosing, and assumed the customization was finished.

Anthropic's `cma-sandboxes` Helm chart for self-hosted Claude Managed Agents (beta) asks for more. The chart uses a dispatcher, which claims work, and sandbox pods, which run sessions. Customizing takes these steps:

1. Build both images, not just the sandbox, from the repository at the release's tag. The install guide on GitHub has the commands.
2. Push them as `cma-dispatcher` and `cma-sandbox`.
3. Tag each with the chart's version, such as `0.1.2` when that chart version is installed.
4. Set `image.registry` to the company's registry.

A deployment that pins image digests must switch to the digests of the newly built images.